**Q: If I connect Reco to Claude with an API key instead of OAuth, doesn't that give Claude access to everything in the tenant?**

No, according to Reco's listing in the Claude marketplace. Reco's MCP server offers two ways to connect. The first is OAuth, which mirrors the permissions you already have in Reco. The second is a scoped API key, intended for automated workflows. The listing states that in both cases "access never exceeds what that credential is already authorized to see." An API key therefore exposes only what falls within its scope, just as an OAuth connection exposes only what your existing Reco permissions allow. The choice of method changes which credential sets the limit, and the limit applies either way.